On rollout morning, two hundred engineers at an insurer try to sign in to Claude Code. Many who have never tried before see `Too many attempts` on the `/device` page. In the terminal, `/login` says `The gateway is limiting sign-in attempts right now`, or `Request failed with status code 429` on older versions.

Claude apps gateway, the company's sign-in service, limits sign-in attempts per IP address, and that limit was reached. Either `listen.trusted_proxies` doesn't cover the load balancer, so everyone shares its address, or many developers share a NAT or VPN egress address.

Kofi, the site reliability engineer on call, looks at audit events with `result: rate_limited`, which show the same one or few `client_ip` values. If the load balancer belongs in `listen.trusted_proxies`, he lists it there first. He then raises `rate_limits` if developers still share addresses.